A QA engineer inherits a plugin whose review shortcut says only which helper to start. She can't tell what that helper checks or which rule files it reads, and she wants to rewrite the file so that both are clear.

The plugin-dev plugin's command-development skill advises that a Claude Code slash command that launches a plugin agent should document the agent's capabilities and reference the plugin resources the agent uses. Its deep code review example does both after naming the code-reviewer agent:

```markdown
The agent will analyze:

- Code structure
- Security issues
- Performance
- Best practices

Agent uses plugin resources:

- ${CLAUDE_PLUGIN_ROOT}/config/rules.json
- ${CLAUDE_PLUGIN_ROOT}/checklists/review.md
```

The first list covers capabilities and the second covers resources. `${CLAUDE_PLUGIN_ROOT}` is an environment variable that resolves to the plugin's absolute path, so the two file paths work across installations without being hardcoded.